# Design note: a run-details panel fed by TypeScript Agent SDK messages

The panel shows two things about an agent run built with `@anthropic-ai/claude-agent-sdk`: the tool calls that were denied and the state of the context window.

**Denied calls.** The table is filled from `permission_denials` on the result message. Every element is an `SDKPermissionDenial`, which supplies two strings, `tool_name` and `tool_use_id`, plus `tool_input` typed as `Record<string, unknown>`. Since the input values are `unknown`, the panel prints them as JSON. A fourth column shows the optional `auto_mode_unchecked` field (Agent SDK v0.3.337 or later), which explains why auto mode denied a call without a verdict from its safety check.

**Status badge.** The badge cannot assume that a `success` result has `is_error` set to false. When some entry in `permission_denials` includes `auto_mode_unchecked`, a `success` result message can come with `is_error: true`. The panel shows both values side by side. A deployment that wants `is_error` to remain false in this case sets `CLAUDE_CODE_DISABLE_UNCHECKED_ACTIONS_ERROR` to `1` in its environment.

**Context chart.** The chart reads `context_usage`, an `SDKContextUsage` object (exported since v0.3.232) on the `SDKAssistantMessage` that delivers a `/context` result. The panel chooses its own colors and layout, because this type is limited to the data required for the usage breakdown. Display fields like `color` and `gridRows` are left out of it, which sets it apart from `SDKControlGetContextUsageResponse`.

**Known blind spot.** The panel's activity list is built from the message stream. Claude Code calculates the `/context` report through token-counting API requests, and the stream does not include them, so the activity list will not show those requests.